**Why both LLM views and HTTP dashboards can read a traced Claude request**

A generic HTTP dashboard can chart Claude Messages API traffic, and a GenAI-aware backend can identify the same requests as model calls, because each OpenTelemetry span from the Anthropic Python SDK carries two sets of conventional attributes. For HTTP tooling there are `http.request.method` (`POST`), `http.route` (`/v1/messages`), `http.response.status_code`, `url.full`, and further `url.*` and `server.*` fields. For recognition as an LLM call, the markers are `gen_ai.operation.name`, set to `chat`, and `gen_ai.provider.name`, set to `anthropic`. Since this tracing is a beta feature, a later version may rename attributes.